"Delay" is one of the four routes out of prioritization in the agent playbook written by Anthropic's forward deployed engineering (FDE) team. It receives use cases that are agent-shaped, meaning they suit an agent technically and commercially, but are not yet ready to build. Each delayed use case carries a short list of what needs to change. A use case that clears both prioritization checkpoints, the agent-shaped check and the readiness check, is instead assigned a dedicated team and advances to Phase 2: Discover and design.